Two routes lead from an event-ticketing company's backend to Claude. The older one runs through the company's Claude Console organization, and the newer one, built for a seating-help chatbot, runs through Microsoft Foundry. To describe how the chatbot's data is kept, the developer opens the Console organization, notes what it shows, and considers the job finished.

Those notes describe the wrong route. A Claude Console organization's data retention settings, including any kind of zero data retention (ZDR), don't apply to calls made through Microsoft Foundry, even though one company owns both. That is true for Hosted on Azure and for Hosted on Anthropic.

For Foundry calls, Anthropic configures what it retains for each Azure subscription. The developer asks the Anthropic account team or the Microsoft seller about the chatbot's subscription.